To decide how much of a film transcript to send at once, a subtitle-translation tool pushes larger and larger requests at each Claude model until one fails, then remembers the last size that worked. The probing runs again every time a model is added.

The Models API makes the probing unnecessary, because it lets code query token limits and model capabilities directly. Its List Models endpoint (the `models/list` method in the API reference) returns three relevant fields for every available model:

- `max_input_tokens`
- `max_tokens`
- a `capabilities` object

The tool can call List Models at startup and size its transcript batches from the two token fields. The `capabilities` object answers feature questions in the same response, such as which thinking settings a model accepts and whether it takes the web search and code execution tools.